A team might want Claude to answer `@claude` mentions but not review pull requests, or the reverse. During `/install-github-app` in Claude Code, each of those is a separate workflow in a list, and unwanted ones can be deselected. Someone not ready for any workflows can decline, keep just the Claude GitHub App, and rerun the command another time. The list appears, unless a `claude.yml` file already exists, after you choose **Set up GitHub Actions workflows** while setting up the Claude Code GitHub Action.